`salesforce-dev` is the primary development agent of the Salesforce Development plugin in the Claude marketplace. It activates automatically in Salesforce projects, which it identifies by the presence of `sfdx-project.json`. The agent routes requests in a set order: through skills, then through the SF CLI (the Salesforce command-line tool), and finally through the direct API as a last resort.